A support ticket says that customers get locked out, and a web developer types "fix the login bug" into Claude Code. The change that comes back addresses a different problem, and she spends the next few messages steering it.

A specific prompt usually saves that round of corrections, because it gives Claude information it doesn't already have. It names the file, describes the symptom and says what "fixed" looks like:

```text
users report login fails after the session times out. look at token refresh in src/auth/, write a failing test that reproduces it, then fix it
```

Preferences belong in the first message too. If two reasonable approaches exist and she cares which one Claude picks, she says so up front, since Claude can't read that preference from the code.